**`onError` kinds and `onFallback` arguments**

`onError` belongs to the TypeScript Claude SDK's beta refusal fallback middleware, `betaRefusalFallbackMiddleware()`. It fires when a streamed refusal gets through to your code, and its `kind` is `no_credit_token`, `chain_exhausted` or `request_failed`. Without your own function, the error is logged. `onFallback` belongs to PHP's `RefusalFallbackMiddleware` and has no default. It runs ahead of every retry and receives the refused message, the fallback entry and that entry's index.